Finding out which skills of the Greenhouse plugin a user's MCP (Model Context Protocol) access unlocks, and which scopes a Site Admin must add, is part of setting the plugin up in Claude. The same setup step tests the connection, matches the user to their Greenhouse user and lists the reqs, or job requisitions, they have open. All of this belongs to the skill called configure.